The first page a reader sees in an initiation report is among the last parts Claude writes. Its bullets synthesize the whole report, and the instructions hold this Investment Summary until all analysis is finished. Once Page 1 exists, the table of contents is auto-generated and every page receives a number. In the report assembly workflow (Task 5) of the initiating-coverage skill, found in Anthropic's anthropics/financial-services repository, writing Page 1 is Phase F and the contents and page-number step is Phase G.